**Q: From skimming the multi-agent-swarm and ralph-loop hooks, it looks like they read individual settings with plain grep and sed, no YAML parser. Have I got that right?**

You have. Once the frontmatter of the `.local.md` settings file is in a `FRONTMATTER` variable, the hook scripts of both Claude Code plugins read one field at a time: `grep` selects the line that starts with the field name, and `sed` removes the name. For string fields they add `sed 's/^"\(.*\)"$/\1/'`, which strips surrounding double quotes. Two lines from multi-agent-swarm's `hooks/agent-stop-notification.sh` show both forms:

```bash
AGENT_NAME=$(echo "$FRONTMATTER" | grep '^agent_name:' | sed 's/agent_name: *//' | sed 's/^"\(.*\)"$/\1/')
ENABLED=$(echo "$FRONTMATTER" | grep '^enabled:' | sed 's/enabled: *//')
```

In ralph-loop's `hooks/stop-hook.sh`, `completion_promise` gets the quote stripping, while `iteration` and `max_iterations` do not.